**Record the value now, draw the line later**

A number on a range can be converted to pass or fail at any time, while a stored pass or fail cannot show how close an output came to the line. This matters when the owner of a Claude-powered app describes competing goals, for instance "shorter is better, but not at the cost of completeness". Grading that preference as a yes or no hides how the two goals trade against each other. For tradeoff criteria like this one, the eval should report a continuous measure.